ASOSpy is a plugin listed in the Claude marketplace. Its listing describes it as "App Store and Google Play market intelligence for Claude," meaning that it brings data about apps in those two stores into Claude. The plugin does this through the ASOSpy MCP server, which is the connection that supplies the data, and the package also includes six research skills.